A chart in Noor's tutoring app shows how much of a helper agent's output went to reasoning. It works on her laptop but throws an "undefined" error on some results in production.

She is reading an optional field directly. On a completed `AgentOutput`, the result of the TypeScript Agent SDK's `Agent` tool, `usage.output_tokens_details.thinking_tokens` is the number of output tokens that were thinking tokens. It covers the subagent's final API request only. Every level of `output_tokens_details` is optional here, so both the object and the field need a guard:

```typescript
import type { AgentOutput } from "@anthropic-ai/claude-agent-sdk/sdk-tools";

function thinkingTokens(out: AgentOutput): number {
  if (out.status !== "completed") return 0;
  return out.usage.output_tokens_details?.thinking_tokens ?? 0;
}
```

Noor should also check which version production runs: `output_tokens_details` requires TypeScript SDK v0.3.228 or later, which bundles Claude Code v2.1.228.